`/ip-legal:takedown`, a skill in the ip-legal plugin of Anthropic's claude-for-legal repository, describes the DMCA §512 notice-and-takedown system as "fast, cheap, and consequential in equal measure." In its account, a takedown is a sworn statement under penalty of perjury that gets content pulled with no judicial review. A counter-notice is a second sworn statement, one that consents to federal jurisdiction and puts the content back. The skill warns that both decisions can become litigation.